A script that pulls vulnerability findings, resolves or reopens them, or sets up projects and their repositories needs credentials, and those credentials carry exactly the permissions of the person who made them. If that person can't see a project, neither can the script. In Claude Security (beta, Enterprise plans), the credential is a personal access token, created under Claude Security settings, and the interface it unlocks is the Claude Security API.